A recipe-planning server has worked for months: midway through a tool call it asks the cook how many guests are coming by calling `server.elicitInput`. Its maintainer, Hana, sets the server's **Protocol Era** to `modern` in the MCP Inspector, and the same tool now errors.

The failure is expected. `server.elicitInput` is the legacy MCP pattern, in which the server sends its own request to the client. Server-to-client requests aren't allowed on a 2026-07-28 connection. The Inspector's test servers use this pattern in their `collect_elicitation` preset, which errors on such a connection too.

Hana's replacement is multi-round tool results (MRTR). Her tool returns `input_required` with the elicitation embedded, the client answers it, and the client retries the `tools/call` under a fresh JSON-RPC id until it reaches `complete`. For a working single-round example, she can run `mrtr_confirm` from `test-servers/configs/mrtr-showcase-http.json` in the Inspector repository.